**Why localhost pages are restricted in Cowork and chat after a browsing policy change**

Restrictions meant for the Code tab's Browser pane carry over to Cowork and chat in Claude Desktop, because all of them use one browser, and they are stricter outside the Code tab. If users can browse there but Claude's tools can't open, read, or act on any page, localhost included, the cause is `browserExternalPageTools` set to `"disabled"`. If the built-in browser is unavailable to users and Claude alike, even for localhost pages, the managed setting responsible is `disableBrowserExternalNavigation` with the value `true`.